A finance controller at a nonprofit has been handed his first supplier assessment. The documents are gathered in one folder, but he is staring at an empty chat bar, and "please review this vendor" seems too vague to send.

For a vendor risk review in Claude Cowork there is a suggested prompt that he can copy as written:

```
Score this vendor's SOC 2, security questionnaire, DPA, and MSA against our risk framework. Write the review memo with a clear go or no-go and the required mitigations with owners. Cite the source document and section for every finding.
```

Before sending it, he makes sure that the folder holds those vendor documents and his organization's risk framework, and that Claude has access to the folder in the Claude desktop app. Claude then writes the scored memo and mitigation list back to that folder.